Route host and port, DNS, and firewall or network policy rules form the checklist for a Claude Enterprise MCP tunnel whose proxy has trouble reaching or resolving an MCP server. Where you stand matters: do the testing inside the proxy's pod or container. The two proxy log messages that call for this checklist are `DNS lookup failed` and `upstream connection failed`.